**Page images in, tables out?**

Can Haiku keep financial tables structured when it only sees PDF pages as pictures?

**Answer:** It did in the sample run of the Claude Cookbook recipe "Using Haiku as a sub-agent" (Python). Claude Haiku 5.5 read Apple earnings PDFs as images and returned Markdown tables in the layout the prompt requested: a label column (metric, category or segment), the current period, the prior-year period, $ Change and % Change. One row from the Q4 report:

```
| Metric | Q4 FY23 (Sept 30, 2023) | Q4 FY22 (Sept 24, 2022) | $ Change | % Change |
|---|---|---|---|---|
| **Total Net Sales** | $89,498 million | $90,146 million | $(648) million | (0.7%) |
```

Units and period labels survive, and parentheses mark a decrease.